**How to build the combinations in a Claude API latency search**

This procedure belongs to a measured latency search, in which many speed changes to a Claude API workload are compared on an eval. It starts from two inputs. One is the set of configurations carried forward, where a configuration is one setting of model, effort and thinking. The other is the list of single changes, each already marked "kept", "can't tell" or "dropped". A kept change that costs quality or money is called a trade.

1. **Write out the combinations.** The first has every change off. The second switches on every kept change that isn't a trade. The rest take that second set and add, one at a time, each trade and each "can't tell" change still in play. Changes that were sized from the logs aren't crossed.
2. **Separate changes that can't run together.** They go in alternative combinations and never share one. Message threads, which stop re-sending the conversation, are a case to check, because a thread excludes some other changes.
3. **Run each combination on each configuration carried forward.** A change measured on one Claude model is only an estimate on another, so a gain seen on one model has to be measured again on the others.
4. **Reset per-message effort for every configuration.** Set it to effort levels that the configuration itself accepts instead of copying the levels from another one.
5. **Put all results in one table.**

When reading the table, count a stack of changes only once that exact configuration has been measured. A stack assembled on paper from separate measurements has no standing in the search until it has been run.